**Switching Claude models changes whether a scan is shrunk**

A form-extraction job sends 1075×1520 scans to the Claude API. With one model the boxes fit the file exactly, and with another they refer to a 924×1307 version of it. The scan's cost is 2,145 visual tokens either way. A budget of 4,784 tokens holds it untouched, while a budget of 1,568 forces the resize even with both sides below 1,568 px. The larger budget belongs to high-resolution-tier models and the smaller to standard-tier models, so the deciding factor is the model's resolution tier.